**A user came back from lunch and their Claude message thread was gone. After I recover, do I keep pointing at the old response id?**

No, the old id is finished. Recovery in message threads (Messages API beta `message-threads-2026-08-12`) is called a replay, and a replay opens a brand-new thread using the same call as the first turn: the system prompt, your stored history plus the new messages, and `thread={"type": "create"}`. The `id` of the new reply is what the next turn continues from. One exception applies: if that reply has `stop_reason == "refusal"`, don't continue from it, and set your stored id to `None`. In Python:

```python
reply = client.beta.messages.create(
    model="claude-opus-5-6", max_tokens=16000, cache_control={"type": "ephemeral"},
    system=SYSTEM,
    messages=history + new_messages,
    thread={"type": "create"},
    betas=["message-threads-2026-08-12"],
)
previous_id = None if reply.stop_reason == "refusal" else reply.id
```